**Q: My Go tool's failures are cryptic driver errors. I'd like Claude to get a sentence I wrote instead. How?**

Deal with the error inside the handler. The beta tool runner in Claude's Go SDK converts any error a handler returns into a tool result flagged `is_error: true`. It does this internally, and intercepting the error on its way to Claude is not currently supported. To pick the wording, catch the failure yourself and return a result in place of the error:

```go
if err != nil {
	return anthropic.BetaToolResultBlockParamContentUnion{
		OfText: &anthropic.BetaTextBlockParam{
			Text: "The document search is unavailable right now.",
		},
	}, nil
}
```

The Go SDK doesn't log failed tools, so log `err` in the same branch if you need the detail later.